**Azure DevOps: moving clones to HTTPS for Claude Desktop**

Azure DevOps will stop working with Git over SSH in Claude Desktop chats and tasks, on both Claude for Government and Claude Desktop on third-party (3P). Users who work with the service need two changes. First, they set up HTTPS credentials for Azure DevOps. Second, they change each clone's remote, the repository address that the clone connects to, to the repository's `https://` URL. The readiness date for this security change is January 4, 2027.